A contractor's engagement at a marketing firm ends on Friday, and the operations lead, Devon, notices that the contractor can still sign in to the firm's Claude account. Devon would like that to stop but is unsure who has the authority.

The firm uses Claude for Work, the name for an organization's Team or Enterprise plan. Each such organization has a designated Primary Owner, who manages members' Work accounts and the associated data. Primary Owners can remove a member's access to the Claude for Work plan account if necessary.

If Devon holds the Primary Owner role, he can take away the contractor's access himself. Otherwise, he should bring the request to the person whom the firm designated as Primary Owner.